# Trimming one skill and switching another off

Consider a Claude Code user with two goals: Claude should see only the name of a skill called `legacy-context`, and a skill called `deploy` should be turned off completely. The first goal calls for the value `"name-only"` and the second for `"off"`. Both fit in one settings block under `skillOverrides`:

```json
{"skillOverrides": {"legacy-context": "name-only", "deploy": "off"}}
```